Claude Platform on AWS is the Anthropic-operated Claude API platform that you access and pay for through an AWS account. Its setup runs in four phases. First, you sign up on the Claude Platform on AWS service page in the AWS Console. Second, you complete the setup of your Anthropic organization. Third, you create a workspace and note its workspace ID. Fourth, you sign in to the Claude Console.